Of the three Claude Tag resources in Terraform, only one leaves stored configuration untouched when it goes away: a destroyed `anthropic_beta_claude_tag_slack_workspace` simply drops out of management, and the workspace keeps its settings. Detaching a Bundle is what happens on a destroy of `anthropic_beta_claude_tag_bundle_target`. The permanent case, where a channel leaves Claude Tag and its sessions and memory are lost, belongs to `anthropic_beta_claude_tag_slack_channel`. The Claude Tag API is a beta limited to Claude Enterprise organizations.